**What goes into a basic Claude request, and how is the token cap spelled per language?**

A basic Messages API request in the Anthropic SDKs passes three things: a model, a maximum token count, and a list of messages. In Python:

```python
import anthropic

client = anthropic.Anthropic()
message = client.messages.create(
    model="claude-opus-5-6",
    max_tokens=1024,
    messages=[{"role": "user", "content": "Hello, Claude"}],
)
```

The token limit's spelling depends on the SDK. Python, TypeScript and Ruby write `max_tokens`. C# and Go capitalize it as `MaxTokens`. PHP uses `maxTokens`, and Java sets it by calling `.maxTokens(1024)` on `MessageCreateParams.builder()`. Check that name first when you translate a Claude call from one language to another.